Someone who operates an MCP tunnel in Claude Enterprise, a deployment that routes Claude's requests to MCP servers, may need to know how long a credential lasts or what maximums apply. Exceeding a maximum can have a large effect, since a tunnel client that has over 100 routes to servers fails to connect and loses all of them. Credential lifetimes and maximums are both collected on the reference page called Limits and credentials.